A sales lead asks Claude what was covered on last week's Zoom call with a prospect. Depending on the recap, she might want to push the meeting to another day, or she might simply read it and move on.

The zoom-mcp skill in the Zoom plugin (Anthropic's knowledge-work-plugins repository) describes a hybrid pattern for this. Claude is to use Zoom MCP first when the user starts with meeting content or recap intent, which is where her question begins. A handoff to the Zoom REST API follows only if the next action becomes a deterministic resource-management step, such as rescheduling or deleting a meeting. If she stops at the recap, REST is never needed. If she asks for the new date, the work moves to REST, because the current Zoom MCP surface has no deterministic tools to create, update, list or delete meetings.